**`navigate` (browser toolset, Claude beta Messages API)**

`navigate` is the tool in the Claude beta Messages API's `browser` toolset that goes to a URL. It can also move through history by going back, going forward or reloading. The URL does not need a protocol: if the protocol is left off, `https://` is the default. Input to the tool has the type `BetaBrowserNavigateInput`, and each call is a `BetaBrowserNavigateToolUseBlock` containing these fields:

```
input: BetaBrowserNavigateInput
name: "navigate"
toolset_name: "browser"
```